A production planner wants to know which parts of the ERP need to be readable before Claude for Manufacturing can do its work. The plugin's onboarding skill checks this list of record types:

- `item` and `assemblyitem`: the part master with standard and average cost, used by every skill.
- `salesorder` and `itemfulfillment`: demand, late orders, and shipments for containment.
- `purchaseorder`, `itemreceipt` and `vendor`: supplier history, plus heat and lot receipts.
- `inventorynumber`: lots on receipts and fulfilments.
- `workorder`: production work orders and closed-job actuals.
- `location`: where stock sits, and which locations belong to this plant.

For each one, onboarding records whether it is present or absent and notes its custom fields, without pulling the rest of the ERP's metadata catalogue.